**"Marketplace is already added from a different source" in Claude Code**

This Claude Code error reports a name collision between plugin marketplaces. It appears when you pass `--marketplace <source>` to the plugin install command, either inside a session or from your shell, and the catalog fetched from that source carries the same name as a marketplace you added earlier from another source. Claude Code leaves the existing marketplace in place and does not install the plugin.

```text
Marketplace "acme-tools" is already added from a different source (github:acme/plugins). To use this source instead, remove that marketplace first with /plugin marketplace remove acme-tools.
```